Four combinations of model and effort level have been tested for a meeting-minutes app on the Claude API, and several remain. The engineer paying for the eval runs wants to know whether the remaining ones need testing too.

His procedure is the model×effort walk of an eval-driven cost-reduction search. Each model and effort pair is a cell, testing one is a probe, and the incumbent is the best configuration so far. The walk stops itself when two conditions hold: no unprobed cell projects under the incumbent's cost, and the extension trigger, the walk's signal to extend further, is quiet.

He projects a cost for each remaining cell. All come out above the incumbent and the trigger is quiet, so the incumbent is the answer. Those costs depend on healthy caching, and the cache is per-model, so he re-verifies cache health after every step of the walk.